Claude Haiku 4.5 carries different model IDs across Amazon and Microsoft platforms. Amazon Bedrock uses one with an `anthropic.` prefix, while Bedrock's `bedrock-runtime` endpoint (the InvokeModel and Converse APIs) uses a longer Bedrock-style ID. Claude Platform on AWS and Microsoft Foundry both use the plain short name.

```
Amazon Bedrock:                   anthropic.claude-haiku-4-5
Amazon Bedrock (bedrock-runtime): global.anthropic.claude-haiku-4-5-20251001-v1:0
Claude Platform on AWS:           claude-haiku-4-5
Microsoft Foundry:                claude-haiku-4-5
```